Phase 1 of the cowork-plugin-customizer workflow, from Anthropic's knowledge-work-plugins repository, is titled Gather Context from Knowledge MCPs. Claude uses company-internal knowledge MCPs, meaning chat, document and email connections, to collect information relevant to the customization scope. Four kinds of information are sought: tool names and services the organization uses, organizational processes and workflows, team conventions (naming, statuses, estimation scales) and configuration values (workspace IDs, project names, team identifiers). The skill's `references/search-strategies.md` file holds detailed query patterns by category.